**Troubleshooting: Vector Search Returns Unexpected Chunks for an Incident ID**

**Symptom.** A RAG pipeline retrieves text chunks with semantic search over vector embeddings only. Asked "what happened with INC-2023-Q4-011?", it returns unexpected results. This case comes from Claude Academy's "Claude with Amazon Bedrock" course.

**Fix.** Switch to hybrid search. Send the question through semantic search and lexical search (BM25) in parallel, then merge what they return. Vector search contributes semantic understanding, BM25 contributes precise keyword matching, and the combination retrieves more accurately.

**Mistake to avoid.** Do not merge the lists by combining their raw scores. Vector search and BM25 use different scoring mechanisms, so their numbers cannot simply be put together. Merge with Reciprocal Rank Fusion (RRF), which scores each document from its ranks:

```
RRF_score(d) = Σ(1 / (k + rank_i(d)))
```

The term rank_i(d) is document d's position in ranking system i, and the sum runs over the systems. For the constant k, 60 is the typical choice, while 1 works well when you want clearer results.

**What the fix produced.** In the course's test of this query, the hybrid approach gave significantly better results than either method alone. The notebook output began as follows:

| Position | Chunk | Approximate score |
|---|---|---|
| 1 | Section 10, Cybersecurity Analysis | 0.0325 |
| 2 | Section 2, software engineering content | 0.0320 |
| 3 | Section 5 | 0.0308 |

The cybersecurity incident report, the most relevant chunk, came first, and related software engineering content followed it.